**Claim-path token check in the `cma-dispatcher` preflight**

On the claim path, where a CMA sandbox pod authenticates with a projected service-account token, the `cma-dispatcher` preflight inspects how that token is confined. The pod leaves `shareProcessNamespace` unset or false and sets `automountServiceAccountToken: false`. The SandboxTemplate has a `worker` container and a `fetch` container that mounts the projected token volume. No container reads a Secret of type `kubernetes.io/service-account-token`. No other container, init containers included, mounts the token volume or the CA under any volume name, or sets `CMA_DISPATCHER_URL`, `CMA_SA_TOKEN_FILE` or `CMA_CA_FILE`.